A legislative drafter has a bill summary due tonight, and her Claude for government requests are being refused. The colleague at the next desk is working normally. The organization's owner confirms that the shared funds have run out and new credit hasn't arrived.

The difference is their seat tiers. Usage on self-managed seat tiers draws directly from the balance of the billing account, the funding pool that pays for the organization, and requests are refused when that balance runs out. People on Anthropic-managed seat tiers keep working. The drafter is on a self-managed tier and her colleague is on an Anthropic-managed one, so moving her to an Anthropic-managed seat tier gets her working again. Moving one person doesn't clear the spend-alert banner in the organization admin portal.